A forum moderator named Deshawn dislikes a rival community and has started filing complaints about every Claude conversation its members share publicly, without checking whether anything is wrong with them. He figures extra complaints cost nothing.

They can cost him his ability to be heard. Anthropic reserves the right to suspend the processing of notices from users who frequently submit notices that are manifestly unfounded. A parallel rule covers the other side: Anthropic also reserves the right to suspend users who frequently provide manifestly illegal content. In both cases Anthropic gives a warning before the suspension. Deshawn can still use the "report" button on shared Claude content or Anthropic's reporting form, but he should save those for content he believes violates Anthropic's usage policies or local laws.